Scaling up one light task can understate an eval run's tokens several times over. For that reason Claude reports a range along with the likely figure, says the estimate depends on just two probed tasks plus its own count of heavy tasks, and waits for the person's yes before running the baseline. In Anthropic's single-agent-loop-kit skill the range comes from `estimate.py`, run against the `probe` variant in the flow dir (the eval's results folder), with `--heavy <k>` giving the number of tasks expected to resemble the heavy one:

```bash
python3 <skill folder>/scripts/estimate.py <flow dir> probe --tasks <n> --reps <r> --heavy <k>
```